# Covering a domain and the hosts under it

A Claude Tag network rule meant for both `example.com` and everything beneath it needs two entries, because `*.example.com` matches only the hosts under the domain and never the bare domain. The plain hostname handles the domain, and the `*.` entry handles the rest. Both belong in `match.hosts` when the rule, called a Bundle Domain, is created through `POST /v1/organizations/claude_tag/bundles/{bundle_id}/domains` in the beta Claude API.

```json
{
  "action": {"type": "allow"},
  "match": {"hosts": ["example.com", "*.example.com"]}
}
```